A developer of a code-review assistant notices that the address saved with his token reads `https://API.githubcopilot.com/mcp`, while his agent declares `https://api.githubcopilot.com/mcp/`. He wonders whether he must re-register the token.

He doesn't need to. Claude Managed Agents (beta) assigns credentials from a vault (a registered credential collection) to Model Context Protocol (MCP) servers by comparing the credential's `mcp_server_url` with the `url` in the agent's `mcp_servers`. Both addresses are normalized first: the scheme and host are lowercased, and default ports and trailing slashes are removed. His two URLs differ only in host casing and a final slash, so they match. A default port written in just one of them would be harmless too.

Three differences do break the match: another path, another subdomain, or a non-default port. With no matching credential, the connection is attempted unauthenticated.